**A permission that Enterprise Admins have and Team Admins lack**

An Admin in a Claude Enterprise organization can view something that an Admin in a Claude Team organization cannot. For the other built-in roles the plan makes no difference: Owners and the Primary Owner have access on both, and Users have it on neither. The permission that varies in this way for Admins is viewing usage analytics.